**New to this. I got `ant auth login` working on my laptop for the Claude API. How do I do the same login step in our CI pipeline and our containers?**

You don't repeat it there. The interactive login in Anthropic's `ant` CLI is intended for development on your own machine, where a person completes the sign-in. CI jobs, servers and containers are non-interactive workloads, and the method for those is Workload Identity Federation.

`ant` picks federation up through environment variables as one step in its credential order. An `ANTHROPIC_API_KEY`, an `ANTHROPIC_AUTH_TOKEN`, or a profile named with `--profile` or `ANTHROPIC_PROFILE` comes earlier in that order and would win, so leave those out of a job that should use federation.